**Comparing the identifiers under `items.sources`**

In the Anthropic Terraform provider (public beta), the `anthropic_beta_claude_tag_slack_channels` data source returns a `sources` object for each Slack channel. That object says which settings level each setting's value comes from, and several of its members identify a channel or workspace. All the attributes below are read-only strings, and their prefixes tell them apart.

| Member | Attribute | Meaning | Starts with |
|---|---|---|---|
| `slack_channel` | `slack_channel_id` | The channel's identifier | `slch_` |
| `slack_parent_channel` | `slack_channel_id` | The parent channel's identifier | `slch_` |
| `slack_workspace` | `slack_workspace_id` | The workspace's identifier | `slws_` |
| `slack_grid_channel` | `slack.channel_id` | Slack's identifier for the channel | `C` or `G` |
| `slack_grid_channel` | `slack.workspace_id` | Slack's identifier for the workspace the channel is in | `T` |

The first two rows share an attribute name and a prefix, so only the enclosing member shows which channel is meant. Under `items.sources.guest_policy` and `items.sources.instructions`, `slack_channel.slack_channel_id` names the channel itself. Under `items.sources.environment_id` and `items.sources.guest_policy`, `slack_parent_channel.slack_channel_id` names its parent, and `slack_workspace.slack_workspace_id` names the workspace.

The last two rows differ in both shape and origin. For `environment_id`, `guest_policy` and `instructions`, the `slack_grid_channel` member wraps its values in a read-only `slack` attribute, described as "Slack's own identifiers for the channel under that other workspace." Example values are `C0456EFGH` for `channel_id` and `T0123ABCD` for `workspace_id`.